**Symptom: a subagent's tool call never gets its approval**

*Applies to:* Claude Managed Agents (beta), multiagent sessions, Python SDK.

A coordinator has delegated work to a subagent, and one of the subagent's tool calls is still waiting. Check these causes in order.

**The client overlooks the request on the session stream.** Anything a subagent needs from the client, whether an approval (`always_ask`, or `auto` with no determination) or a custom tool result, is cross-posted to the primary thread. The event's `session_thread_id` identifies the originating thread. A filter that discards events bearing another thread's ID throws these requests away. No per-subagent stream is needed.

**The client answers only from idle events.** If the agent uses async tools, respond to each call at the call's own event. An idle is the wrong trigger.

**The handler tests the wrong condition.** A call awaiting approval has `evaluated_permission` equal to `"ask"`. This handler, invoked for every tool-use event, covers it:

```python
confirmed = set()  # IDs already confirmed in this session

def handle_tool_use(event):
    if event.evaluated_permission == "ask" and event.id not in confirmed:
        confirmation = {
            "type": "user.tool_confirmation",
            "tool_use_id": event.id,
            "result": "allow" if approve(event) else "deny",
        }
        client.beta.sessions.events.send(session.id, events=[confirmation])
        confirmed.add(event.id)
```

**`approve()` is waiting for someone who is absent.** That function is yours to write: it asks a person or applies your own rule. When the session runs unattended it should return a false value, so that the result is `"deny"`.